**Getting browser errors and warnings from a tab**

Errors, warnings and log entries from a tab's console can be retrieved through the browser toolset of the Claude platform's beta Messages API, with each entry on its own line. What comes back is limited to output gathered after the driver attached to the tab and after the previous read. An empty reply is therefore no proof of zero traffic when the tab existed before the attach. The action that does this is `read_console`, and its input type is `BetaBrowserReadConsoleInput`.